Swapping the model ID looked like a one-line change to the engineer of a subtitle-timing tool, yet two other settings vanished from the trial run. The agent, built on Claude Managed Agents (beta), had an effort level and an inference geography set in its `model` object. A session's `model` override, passed through `agent_with_overrides`, replaces that object entirely.

Without `effort` in the override, the session runs at the overriding model's default effort level. Without `inference_geo`, the pin that fixes which geography serves model requests is cleared, and the session follows the workspace's `default_inference_geo`. Keeping the settings means restating them, as in this Python value, where `agent_effort` and `agent_geo` hold the agent's original choices:

```python
"model": {
    "id": "claude-sonnet-5-6",
    "effort": agent_effort,
    "inference_geo": agent_geo,
}
```

An effort level the model doesn't support returns a 400 error, and the geo is checked against `allowed_inference_geos`.